**Worked example: "What time is it?" with Claude on Amazon Bedrock**

A server offers Claude one tool, `get_current_datetime`, through the Amazon Bedrock Converse API. A user asks, "What time is it?" The exchange takes two requests.

**Request one.** The server sends the user's question. Claude replies with an assistant message containing a line of explanatory text and a `toolUse` part, the structured description of the call it wants made.

**Extracting the request.** From the `toolUse` part the server reads three values. The `name` is `get_current_datetime`, matching the tool name in the server's JSON schema exactly. The `input` is a dictionary of arguments in which `date_format` is `"%H:%M:%S"`. The `toolUseId` is a unique identifier, and the server holds on to it because returning the result requires it.

**Running the tool.** Claude has only asked for the call. The server itself executes the real function with the supplied `date_format` and obtains the time.

**Request two.** The server sends the function's output back as a ToolResult part, and it sends the complete conversation history with it. The messages are now, in order:

1. User: "What time is it?"
2. Assistant: the text part and the `toolUse` part
3. User: the ToolResult part, sent with the saved `toolUseId`

Two details deserve attention. The tool's output travels in a message with the user role, even though a function produced it. The first two messages are also repeated in request two: the ToolResult goes along with the original question and the assistant's tool use message, never as the only message.